A systems architect wants an AI assistant to answer questions from the company's business software, sensor records and manuals, and is unsure how to decide what each person's assistant may read. TAMKO Building Products, a shingle manufacturer, described its setup in a customer story with Anthropic. It connected Claude to SAP, Salesforce, plant historians (the systems that record sensor data from its plants) and 47,000 documents through six enterprise integrations built on MCP, the Model Context Protocol. Access follows the employee: Claude sees only what the person using it can already see. CEO David Humphreys explained that TAMKO first built connections one plant at a time, found that would take too long because its plants have so much in common, and built six shared connections for the whole company.